Completed items come first, under Yesterday, with a ticket reference if one is available. Planned items follow under Today, with ticket references. The last part, Blockers, states each blocker along with its context and who can help. All three sit in Markdown beneath the heading `## Standup — [Date]`. This layout is the output template of the `/standup` skill, which belongs to the Engineering plugin in Anthropic's knowledge-work-plugins GitHub repository.